**Prerequisites for `/claude-api managed-agents-secure`**

The `/claude-api managed-agents-secure` command, part of the Claude API skill in Claude Code, checks the security settings of an agent on Claude Managed Agents (beta). It has two preparation steps. First, update Claude Code. Second, set up the `ant` CLI for the agent's workspace. Then run:

```text
/claude-api managed-agents-secure
```